**Is there a way to limit how much content the Claude API puts into one exported OpenTelemetry span? And what's the highest value allowed?**

Use `traces.max_content_bytes` on the telemetry destination. It sets the most bytes of content that one exported span can contain, from 1 up to the Claude API's maximum. For example, on `POST /v1/organizations/telemetry_destinations`:

```json
{
  "endpoint_url": "https://gateway.example.com",
  "workspaces": { "type": "all" },
  "traces": { "max_content_bytes": 1000 }
}
```

A value of `null` sets no bound of your own, so only the API's maximum applies, and leaving the field out on create is the same as `null`. As for the ceiling, the error that the API returns for a value above the maximum states what the maximum is.